**Auto-approving workflow runs in the TypeScript Agent SDK**

To have dynamic workflow runs approved automatically in the Claude Agent SDK, add one tool name to the query's list of allowed tools. A dynamic workflow orchestrates many agents from a script that the runtime executes outside the conversation context. The feature requires the TypeScript Agent SDK at v0.3.149 or newer. The option to edit is `allowedTools`, and the entry it needs is `Workflow`.

```typescript
const options = {
  allowedTools: ["Read", "Grep", "Workflow"]
};
```